**What a client sees when a Managed Agents session hits trouble**

While the agent in a Claude Managed Agents session is actively doing work, the status event to expect is `session.status_running`, sent when the session starts running. If something goes wrong during processing, the error is reported by `session.error`. Some errors are retryable, and after one of those the session is (re)scheduled and stands ready for the orchestration system to pick it up. That state has its own event type, `session.status_rescheduled`, which lets an alerting rule distinguish a session awaiting pickup from one that is working.